curl's `--remote-header-name` option (`-J`) normally saves a download under the name in the `Content-Disposition` header. It doesn't read the `filename*` form, which is what Compliance API file downloads for Claude Enterprise send, so set the name yourself with `--output`. A script can get the name from the file's `filename` field in the chat messages or Get file metadata response, or by decoding `filename*`.